**Email agent demo (claude-agent-sdk-demos): what props does my component get, and how do I type it?**

It gets two props, `state` and `onAction`. The UI State and Components Specification for the email agent in `anthropics/claude-agent-sdk-demos` types a component in TypeScript as `React.FC<ComponentProps<StateType>>`, where the type argument is the interface describing your UI state, the persistent data the component renders. The `state` prop holds the entire state object rather than a slice of it, so you destructure the parts you need. The `onAction` prop is the function for triggering actions. For the financial dashboard, the state type is imported from `../ui-states/financial-dashboard`:

```typescript
import React from 'react';
import { FinancialDashboardState } from '../ui-states/financial-dashboard';

export const Component: React.FC<ComponentProps<FinancialDashboardState>> = ({
  state,
  onAction
}) => {
  const { expenses, categories, monthlyTotals } = state;
  // ...
};
```